Inside the Claude chat, the Scriptivox plugin shows four things. It displays a transcript together with its audio, and clicking a line starts playback from that point. It shows progress while a file is transcribing. It opens the user's library of past transcripts. It also provides a subtitle editor, which downloads subtitles as SRT or WebVTT files.